# Five mistaken beliefs about web tools in Claude Managed Agents

Each statement below concerns the `web_search` and `web_fetch` entries of the agent toolset in Claude Managed Agents, which is in beta under the header `managed-agents-2026-04-01`. All five are wrong.

**"A Unicode domain that works in the Messages API works here."** Managed Agents requires ASCII in `allowed_domains` and `blocked_domains`. Write an internationalized name in its `xn--` (Punycode) form. The Messages API does take Unicode entries, but it recommends against them.

**"I can limit calls with `max_uses`."** That option belongs to the Messages API web tools. The Managed Agents toolset does not offer `max_uses`, and it lacks `citations` and `cache_control` as well.

**"The grader can look things up if I allow the right domains."** In outcome-driven sessions the grader has neither `web_search` nor `web_fetch`. No domain list or other web tool setting changes this.

**"A subagent's allow list grants it extra sites."** In a multiagent session, an agent listed in the `predefined_agents` list of `subagents` can only narrow its reach. With its own `allowed_domains`, it gets the hosts covered by both its list and that of the agent the session runs. With `blocked_domains`, it stays within the session agent's `allowed_domains`, minus the hosts it blocked.

**"Domain lists are frozen once a session exists."** While a session is idle, you can change its lists by updating the session's tools. The session uses the new lists from then on.